Three people share a data team at a retailer: one looks after definitions and ownership, one builds sales reports, and one maintains pipelines. Their manager wants a single way for all three to reach the company's data catalog from an AI assistant, and he wonders whether one tool suits such different jobs.

The Collibra plugin in the Claude marketplace names all three roles. Its listing describes Collibra's MCP server, which connects AI assistants to an enterprise data intelligence platform, as "Governance-aware and built for data stewards, analysts, and engineers alike." That description is the listing's own claim. The listed capabilities cover a matching range of work: managing data classifications, searching data assets and business glossary terms in natural language, and exploring upstream and downstream technical lineage. The manager can add the plugin through the "Add to Claude" link on the listing.